**`tool_choice`, images and message content**

Changes to `tool_choice`, to images, or to message content invalidate only the messages tier of the Claude API prompt cache. The tools cache and the system cache both stay valid. In practice, an application can set a different `tool_choice` on each request and keep its cached tool definitions and system prompt. The change is not free of effect, though: the messages cache, which covers the conversation history, is invalidated.